**Finding out which caption features are available in a Zoom meeting**

An app on the Zoom Meeting SDK for Windows can ask the caption controller, `IClosedCaptionController`, seven questions about feature availability. Captions are covered by `IsCaptionsEnabled()` and manual captions by `IsMeetingManualCaptionEnabled()`. The live transcription feature is reported by `IsLiveTranscriptionFeatureEnabled()`, multi-language transcription by `IsMultiLanguageTranscriptionEnabled()`, and receiving spoken-language content by `IsReceiveSpokenLanguageContentEnabled()`. Requests to start transcription map to `IsRequestToStartLiveTranscriptionEnabled()`, and text translation to `IsTextLiveTranslationEnabled()`. The Zoom plugin in anthropics/knowledge-work-plugins prints all seven in a function named `checkTranscriptionFeatures()`.

```cpp
std::cout << "Request to start enabled: " 
          << g_captionController->IsRequestToStartLiveTranscriptionEnabled() << std::endl;
std::cout << "Text translation enabled: " 
          << g_captionController->IsTextLiveTranslationEnabled() << std::endl;
```